Ahead of tax season, an accounting firm's staffing tool emailed Claude Enterprise invitations to every temporary preparer on its shortlist. Many never responded, yet the firm has fewer free seats than its member count suggests.

Unaccepted invites explain the gap. On a Claude Enterprise plan with a finite seat pool, an invite in the `pending` state holds a seat even though the person has not joined. The seat is freed in one of two ways: the invite is withdrawn, or it expires.

The developer can reclaim seats through the Admin API by listing invites (a `GET` request that needs the `read:members` scope), picking the `pending` ones for preparers who were not hired, and withdrawing them with a key that has `write:members`. On plans without a seat pool this cleanup frees nothing, because invites there consume nothing.